A mobile developer keeps getting pull requests sent back with comments about missing tests and an edge case he overlooked. He wishes these problems would surface while he is still working in his editor, before a colleague ever sees the change.

Qodo Gen works at that stage. It is Qodo's IDE extension, powered by Claude, and it automatically generates tests and identifies bugs before code review, so edge cases are caught early in development. Anthropic's customer story on Qodo put Qodo Gen at 40,000 monthly active users. It covers the development stage of Qodo's lineup; once the code reaches a pull request, a separate Qodo product, Qodo Merge, provides the review.